A staff engineer planning an automated rewrite faces thousands of repetitive edits and a handful of hard conversions, and she wonders whether one model should handle them all. Anthropic's forward deployed engineers suggest splitting the work in "How to prepare for AI-driven code modernization projects" (September 2026). They advise considering models like Sonnet, which they describe as balancing cost and capability, for mechanical, high-volume work. The condition is that the certificate, the set of conditions a change must meet to be considered correct, fully checks that work. More intelligent models are kept for two jobs: hard transformations, and the adversarial reviews that verify correctness. One certificate condition the article lists is that independent adversarial reviews by Claude, each in a fresh context window, find no blocking issues.